# Troubleshooting: new setup-created CA on a Docker Compose MCP tunnel

This entry covers a Claude Enterprise MCP tunnel on Docker Compose whose certificate authority (CA) was created by the setup component. You deleted `data/ca.crt` and `data/ca.key`, ran setup again, and are now confirming the result. Run the commands in the deployment directory.

## The certificate check doesn't print `OK`

The check tests whether the stored CA signed the stored server certificate:

```bash
sudo openssl verify -no-CApath -no-CAstore -CAfile data/ca.crt data/tls.crt
```

`OK` is the only result that lets you continue. With any other output, revoke nothing. If setup itself failed, correct the error and run setup again.

## The proxy log doesn't show a reload

Rerun this command until you see `TLS certificate reloaded`:

```bash
docker compose logs --since 1h mcp-proxy
```

Read the time on the line, because it must be later than your setup run. If 2 minutes pass without such a line, stop waiting and create the proxy and tunnel client containers again.

## The CA fingerprint is the same as before

Print the fingerprint and compare it with the one recorded at the start. An unchanged value means you revoke nothing. Check the procedure's conditions: the `setup` service and `.env` must match the reference deployment, apart from your own values, any forward proxy lines and any `COMPOSE_PROJECT_NAME` line. Then start again at **Delete the stored CA**.

## The fingerprint changed, but the tunnel has added hosts

The replacement runs on the first host. Copy the new certificate to every host that you added, and wait until each one has it. Only then test the tunnel with a tool call.